**Worked example: tracing one streamed Claude response, event by event**

Suppose your server sends Claude the message "Write a 1 sentence description of a fake database" with response streaming turned on. Streaming means that the reply arrives in pieces while it is being generated. Claude answers immediately to indicate that it has the request and is beginning to write, and then delivers the reply as a run of small events. Your server made one request, and every event in the trace below is part of it.

| Step | Event type | What it tells your server |
|---|---|---|
| 1 | MessageStart | A new message is being sent. |
| 2 | ContentBlockStart | A new block is starting. |
| 3 | ContentBlockDelta | Here is a chunk of generated text. |
| 4 | ContentBlockDelta | Here is another chunk. |
| 5 | ContentBlockDelta | Here is a further chunk. |
| 6 | ContentBlockStop | The current content block has been completed. |
| 7 | MessageDelta | The current message is complete. |
| 8 | MessageStop | Information about the current message ends here. |

The block that opens at step 2 is a container for content, which can be text, tool use, or other content. In this trace it holds the sentence about the database.

Steps 3 to 5 are the ones that matter for the screen. ContentBlockDelta is the type that repeats, and it carries the actual generated text, so its content is what the application displays to the user.

The last three steps close things at different levels. ContentBlockStop finishes the block, MessageDelta reports that the message itself is complete, and MessageStop ends the information about that message.